**The auto-update toggle is missing from `/plugin` Marketplaces in Claude Code**

When the auto-update toggle has disappeared and no marketplace refreshes its plugins automatically, check your environment. Three variables produce both effects, and a single one is enough: `CLAUDE_CODE_DISABLE_NONESSENTIAL_TRAFFIC=1`, `DISABLE_AUTOUPDATER=1`, or `DISABLE_UPDATES=1`. You can keep such a variable in place and still lift its effect on plugin auto-update and the toggle by adding one more variable, `FORCE_AUTOUPDATE_PLUGINS=1`.